`crossSessionInbound` is the Claude Code setting that governs messages arriving from your other sessions through cross-session messaging. With the value `refuse`, Claude Code discards the incoming messages that the setting covers:

```json
{
  "crossSessionInbound": "refuse"
}
```

Its strength depends on where you put it. A `refuse` in `.claude/settings.local.json` applies over every other source. A `refuse` in `.claude/settings.json` or in your user settings can be overridden by the `--settings` flag and by other sources.